**If someone else keeps the conversation history**

Developers who leave history to Claude Managed Agents, claude.ai, or Claude Code can skip any rework around returned thinking blocks. Those who leave it to the Claude Agent SDK can skip it too, on one condition: the system prompt they supply to the SDK does not vary. The same exemption covers applications that never call a model with preserved thinking. The feature these groups need not prepare for is the Claude API's prefix check, which compares the `system`, `tools`, and messages ahead of each thinking block.